A personal Microsoft account, connected through Claude's Microsoft 365 connector on a Free, Pro, Max, or Ultra plan, gives Claude access to OneDrive and Outlook. In OneDrive, Claude searches the user's own drive, including shared items the user has added to it, and can create, update, move, rename, and delete files. In Outlook, it searches email and calendar. It can also draft, send, and organize email, move messages to Deleted Items, manage calendar events, and send invitations to attendees.